**Does every Claude model take every effort level?**

*I thought effort was a universal setting. Can I use `max` on any model in Claude for Foundation Models?*

That belief doesn't hold. Five effort levels exist: `low`, `medium`, `high`, `xhigh` and `max`. Which ones are usable depends on the model, and certain models take no effort setting whatsoever. In the beta Claude for Foundation Models Swift package, each `ClaudeModel`, the value identifying a model, declares the levels its model supports, if there are any. Whatever level you request, for example through the `fixedEffort:` argument of `ClaudeLanguageModel`, has to be among those the model accepts. Compiled-in constants come with this declaration filled in. For an ID that isn't compiled in, you list the levels in `effortLevels` yourself.